**Combining filters on `usage_report/messages`**

`usage_report/messages`, the usage endpoint of Anthropic's Admin API, accepts filters and time parameters together in one request. The Claude Cookbook's usage and cost guide sends `starting_at` and `ending_at`, both formatted `%Y-%m-%dT%H:%M:%SZ`, along with `models[]`, `service_tiers[]` and `bucket_width: "1d"`. A 7-day range then yields 7 daily buckets in the response's `data` list. The Python request uses an Admin API key (`sk-ant-admin...`):

```python
import os
from datetime import datetime, time, timedelta
import requests

end_time = datetime.combine(datetime.utcnow(), time.min)
params = {
    "starting_at": (end_time - timedelta(days=7)).strftime("%Y-%m-%dT%H:%M:%SZ"),
    "ending_at": end_time.strftime("%Y-%m-%dT%H:%M:%SZ"),
    "models[]": ["claude-sonnet-5-5"],
    "service_tiers[]": ["standard"],
    "bucket_width": "1d",
}
response = requests.get(
    "https://api.anthropic.com/v1/organizations/usage_report/messages",
    headers={
        "anthropic-version": "2023-06-01",
        "x-api-key": os.getenv("ANTHROPIC_ADMIN_API_KEY"),
        "Content-Type": "application/json",
    },
    params=params,
    timeout=30,
).json()
print(len(response.get("data", [])))
```